After a spring promotion, Priya, who runs marketing for a chain of yoga studios, has to report how it went. The promotion used three kinds of content: a series of messages to subscribers, a sign-up page built for the offer, and two articles on the company website. She wants to see how the whole effort performed across all three.

Her team works in HubSpot, so the HubSpot integration for Claude fits the job. Listed in the Claude marketplace, it can analyze campaign performance across emails, landing pages and blog posts, which are the three content types in her promotion. Once she has added it through the listing's "Add to Claude" link, Priya can ask Claude to analyze the campaign's performance over those channels.